After requesting two generative pieces, one of particles and one of flowing lines, a science communicator notices that the surrounding interface looks the same while the sliders differ, and asks which parts will carry over next time. Anthropic's algorithmic-art skill, in the anthropics/skills repository, names three constants: Anthropic branding (colors, fonts, layout), seed navigation, which is always present, and a self-contained HTML artifact. Everything else is variable: the algorithm itself, the parameters, the UI controls and the visual outcome. The fixed parts provide a consistent user experience, and the branding applies to UI styling, not to the art's colors. For the variable parts, the skill tells Claude to trust creativity and let the algorithmic philosophy, the written description of the piece's computational approach, guide the implementation.